Disconnecting a Slack workspace, deleting a channel in Slack, or removing a channel also erases the related cloud session transcripts, and the Compliance API can't retrieve them from then on. No default retention period applies, so their lifetime is in the organization's hands. This is how Claude Tag session transcripts behave, and an organization that has to keep them should archive its own copies during ingestion.